**Design note: tracing expectations per cloud for a Claude product**

*Context.* Our product is deployed for customers on AWS, Google Cloud and Microsoft Foundry. It has a chat feature built on the Messages API and a planned agent feature built on Managed Agents. We want both visible through OpenTelemetry, the vendor-neutral standard that describes a request as a trace and its steps as spans, so that we can debug slow requests and track token spend.

*AWS.* Support splits by offering. Amazon Bedrock and Amazon Bedrock (bedrock-runtime) list OpenTelemetry for the Messages API only, whereas Claude Platform on AWS adds Managed Agents. We will target Claude Platform on AWS, where both APIs have tracing available on all models.

*Google Cloud.* A similar split applies, this time by who manages the offering. Claude Models on Google Cloud (Anthropic managed) covers both APIs on all models and is our target. Claude Models on Google Cloud (Google managed) would serve the chat feature, because Messages API tracing is available there on all models, but Managed Agents is absent from its tracing support.

*Microsoft Foundry.* Chat requests can be traced, since OpenTelemetry is available for the Messages API on all models. Managed Agents is not listed for tracing on Foundry, so we will not promise session traces to these customers.

*Decision.* The chat dashboards apply to all three clouds. The agent dashboards, which group spans by `anthropic.session.id` to follow a whole session, are planned only for Claude Platform on AWS and the Anthropic managed Google Cloud offering.